**Does a session need special parameters to use dynamic workflows in Claude Managed Agents, and can an end user ask for a run on the spot?**

Create the session the way you would for any agent. Dynamic workflows are configured on the agent, through `multiagent={"type": "multiagent_20261001", "workflows": {"type": "enabled"}}` in the Python SDK, and the session copies that setting when it's created. Then describe the work in a `user.message`.

That message can also ask for a workflow run (the background program that runs many agents), on top of whatever the system prompt says. For instance: "Review these 80 contracts, and use a workflow run." There's no additional API call for starting a run, and the agent still determines whether and when to start one. Managed Agents is in beta, and this type isn't available on Amazon Bedrock.